The `google-reviews` component of Zapier for Home Services, a plugin in the Claude marketplace, is meant to get a home service business more Google reviews. It does so by sending customers a review link through Zapier. The trigger is a job being marked complete, and the listing names three tools where that can happen: Jobber, Housecall Pro and ServiceTitan.